An advisor who has never written a program wants to see how the Claude for Financial Advisors plugin is put together, and he worries he will open the repository to find source code he cannot read.

What he will find is text. Anthropic's contributing guide for anthropics/claude-for-financial-advisors says it in one line: "Everything in this repo is Markdown and JSON." The plugin is a set of skills written as plain instructions. A skill is a Markdown file such as `skills/<skill-name>/SKILL.md`, and an agent is a Markdown file such as `agents/<name>.md`. The JSON side includes `.mcp.json`, where connectors to outside systems are declared, along with `.claude-plugin/plugin.json` and `.claude-plugin/marketplace.json`. Adapting the plugin therefore means editing files in those two formats.